Every day, Amazon S3 is scheduled to write Parquet listings of all object versions of slab and media data back into a customer-held Enterprise Frontier Safeguards (EFS) bucket. Where a report lands depends on what it covers. Listings of the top-level `slab/` and `media/` folders go to `inventory`, produced by the S3 Inventory configurations `anthropic-slab` and `anthropic-media`. Listings of the same two folders under `safeguards-data/` go to `safeguards-data/inventory`, and the Terraform setup file names those configurations `anthropic-safeguards-slab` and `anthropic-safeguards-media`.